**Timing Problems in Zoom Virtual Agent Integrations**

Anthropic's knowledge-work-plugins repository on GitHub contains a Zoom plugin for Claude under `partner-built/zoom-plugin`, meant for planning, building and debugging Zoom integrations. Its virtual-agent skill has a troubleshooting page titled "Common Drift and Breaks", which treats five Zoom Virtual Agent problems: an SDK that is not ready, a campaign that is configured but not showing, subdomain or login failures, a script tag that loads inconsistently, and deprecated URL command usage. Two of the five concern the order in which things happen on a page.

The first is the SDK (software development kit) not being ready. Its symptom is that `window.zoomCampaignSdk` is undefined. The guide's remedy has two parts. Logic should be registered only after the `zoomCampaignSdk:ready` event, and `waitForReady()` is the preferred route when it is available.

The second is inconsistent loading of the script tag. For this entry the guide names a cause: the `defer` attribute can break execution order in certain third-party-link flows. The claim is limited to those flows and is stated as a possibility. The fix is to remove `defer` or to use `async`, and the choice between them is based on the page lifecycle.

The two fixes apply in different places. The readiness fix changes when the integration's own logic is registered, while the loading fix changes an attribute on the script tag.